**I'm looking at Zoom Phone auto receptionist policies, and some endpoints talk about a "policy subsetting". I assume subsettings get their own resource name in the OAuth scopes?**

They don't. In the Zoom plugin's granular scopes reference (`anthropics/knowledge-work-plugins`), policy and subsetting endpoints all use the `auto_receptionist_policy` resource, always with `:admin` or `:master` appended.

- "Get an auto receptionist policy" uses `phone:read:auto_receptionist_policy`.
- "Add a policy subsetting" uses `phone:write:auto_receptionist_policy`.
- "Delete a policy subsetting" uses `phone:delete:auto_receptionist_policy`.
- "Update an auto receptionist policy" and "Update a policy subsetting" share `phone:update:auto_receptionist_policy`.

A complete string for either update endpoint is `phone:update:auto_receptionist_policy:admin` or `phone:update:auto_receptionist_policy:master`.